Tool use guidance in the `claude-api` Agent Skill has two layers for function calling on the Messages API: conceptual foundations and examples specific to the project's language. The beta tool runner is included where it is available. Streaming patterns are a separate topic in the same skill, giving Claude implementation details for building chat UIs and handling incremental display.